A higher bill with no errors and every request succeeding is what the most expensive Claude prompt caching failure looks like in production. A successful response therefore says nothing about whether the cache was hit. Confirmation has to come from the token counts in the response's `usage` object, where `cache_read_input_tokens` shows how many tokens the cache served; no other evidence is ground truth.